**Is there an example of how Claude Tag decides to page someone, and does it merge duplicate tickets by itself?**

Claude Academy's escalation-triage example covers both. Four escalations were posted one Tuesday, and Claude Tag replied to each in its own thread. It rated one escalation a P1 because three related reports had come in, and for that reason it mentioned Zoe, the person who receives the P1 pages. In the same example, Claude Tag noticed a likely duplicate ticket and flagged it, but it did not merge anything. The merge was left to a support agent, who should open the ticket that Claude matched before merging.